**Once the built-in check is gone, what happens in a Code session if our provider doesn't send a verdict?**

In Claude Desktop 19.9903.1 or later on an LLM gateway, take a Code session that would have switched to Claude Code's built-in safety check with a card or notice. After that check ends for all organizations on February 16, 2027, the session shows a notice starting `Auto mode can't check actions in this session`. Sessions on an SSH host behave the same way.

From that point, Code asks the user to approve actions that need a review, and each one waits for the reply. Where Auto mode block rules are set, Code refuses those actions without offering approval, since only a safety check can apply the rules.